**Reference card: memory calls in every SDK for Claude Managed Agents**

Three operations cover most direct work on memories in a Managed Agents memory store (beta), the persistent storage that agents use across sessions.

- **Create** (`POST /v1/memory_stores/{memory_store_id}/memories`) adds a memory at a `path`. It never overwrites, so it is the wrong call for changing something that already exists.
- **Update** (`POST /v1/memory_stores/{memory_store_id}/memories/{memory_id}`) is the call for changing an existing memory.
- **Retrieve** (`GET /v1/memory_stores/{memory_store_id}/memories/{memory_id}`) fetches one memory with its full content.

| Language | Prefix | Create | Update | Retrieve |
|---|---|---|---|---|
| Python, Ruby | `client.beta.memory_stores.memories.` | `create()` | `update()` | `retrieve()` |
| TypeScript | `client.beta.memoryStores.memories.` | `create()` | `update()` | `retrieve()` |
| Go | `client.Beta.MemoryStores.Memories.` | `New()` | `Update()` | `Get()` |
| C# | `client.Beta.MemoryStores.Memories.` | `Create()` | `Update()` | `Retrieve()` |
| Java | `client.beta().memoryStores().memories().` | `create()` | `update()` | `retrieve()` |
| PHP | `$client->beta->memoryStores->memories->` | `create()` | `update()` | `retrieve()` |
| Rust | `client.beta().memory_stores().memories().` | `create()` | `update()` | `retrieve()` |
| `ant` CLI | `ant beta:memory-stores:memories` | `create` | `update` | `retrieve` |

Go is the one SDK that changes the verbs: `New()` creates and `Get()` retrieves. C# shares Go's capitalized prefix but keeps the words `Create()` and `Retrieve()`. Java and Rust both chain method calls, and they differ in casing, with `memoryStores()` in Java and `memory_stores()` in Rust.

In Python, with `store` as the memory store and `mem` as one of its memories, reading the body looks like this:

```python
retrieved = client.beta.memory_stores.memories.retrieve(
    mem.id,
    memory_store_id=store.id,
)
print(retrieved.content)
```

Code that sets beta headers explicitly should send `agent-memory-2026-07-22` on these calls and must not add `managed-agents-2026-04-01`, since the pair returns a `400` error. Amazon Bedrock is the exception: there, memory store requests use `managed-agents-2026-04-01`, and `agent-memory-2026-07-22` shouldn't be sent.